**Our Java app gets its Bedrock bearer token at runtime, so it's never an environment variable. How do I hand it to the Anthropic SDK, and what type does the region take?**

Build the backend yourself. `BedrockBackend.builder()` takes the token through `.apiKey(...)` and the region through `.region(...)`. The region is AWS's `Region` type, imported from `software.amazon.awssdk.regions.Region`:

```java
import com.anthropic.bedrock.backends.BedrockBackend;
import com.anthropic.client.AnthropicClient;
import com.anthropic.client.okhttp.AnthropicOkHttpClient;
import software.amazon.awssdk.regions.Region;

AnthropicClient client = AnthropicOkHttpClient.builder()
    .backend(BedrockBackend.builder()
        .apiKey("your-bearer-token")
        .region(Region.US_WEST_2)
        .build())
    .build();
```

Replace the placeholder string with your token. If you call a model numbered 4.6 or lower, such as Claude Opus 4.6, pin the SDK to a version from before API version `2026-10-21`. Those models don't support that version on Amazon Bedrock and can return a 400 error.